*To test a paused nightly job in Claude Managed Agents, I've been unpausing it, editing the cron time to a minute from now, and waiting. Surely there's something less clumsy?*

Skip all of that and call RunDeployment on the scheduled deployment:

```
POST /v1/deployments/{deployment_id}/run
```

A run is triggered immediately, marked with `trigger_context.type: "manual"`. The call works while the deployment is paused, so you need neither the unpause nor the schedule edit. Like a scheduled trigger, the manual attempt writes a `deployment_run` record containing either the new `session_id` or an `error.type`, which tells you how the trigger went. The Python and TypeScript method is `client.beta.deployments.run`. This is a beta endpoint that uses the `anthropic-beta: managed-agents-2026-04-01` header.